**Heartbeat timer appends progress too often**

*A timer appends a `status: "running"` update for my async tool call every so often, whether or not Claude has replied. Now: `each tool_use must have a single result`.*

The Claude Messages API needs a response from Claude between two results of one call, and two progress updates in a row break that. When the older of the pair is a progress update (a running result after the call's first), replace both with a single block. Include both outputs and take `status` from the newer result:

```json
{
  "type": "tool_result",
  "tool_use_id": "<id of the tool_use block>",
  "status": "running",
  "content": [{"type": "text", "text": "Shard 3 indexed. Shard 4 indexed."}]
}
```

Had the newer result been `"completed"`, the merged block would say `"completed"`.